Rafael, a freelance bookkeeper, pays for Claude's Max plan and works in both Claude and Claude Code. He has heard that a connected tool can now stop mid-task and ask him a question, and he wants to know whether his plan includes that or whether he has to wait.

The feature is MCP elicitation, in which a Model Context Protocol (MCP) server pauses a call to request input through a form or a link. Anthropic's Claude changelog announced it as generally available in Claude and Claude Code on Pro, Max, and Ultra plans, so Rafael's Max plan is covered in both products. One condition applies: availability is "with servers that support it," which means the particular MCP server he connects must support elicitation before it can send him such a request.